**Limits of embedded verification in Claude Code**

Embedded verification, where a check is written into the skill that produces the work, only works on skills you can edit. Delba de Oliveira's July 22, 2026 article names two kinds that qualify: skills you wrote yourself, and skills installed at project level where the SKILL.md file is under your control. Built-in skills and plugin-managed skills, the kind that get overwritten on update, are off-limits. For those, she says to chain instead, meaning one skill calls another at its end.